Overnight, an agent reconciles a furniture retailer's purchase orders against invoices, calling tools again and again. Its developer wrote a loop that deletes the oldest messages as the history grows, and wonders whether the Claude API has a recommended approach.

It does. Any growing conversation eventually approaches the limit of the context window, the text Claude can reference when generating a response. For long-running conversations and agentic workflows like this one, server-side compaction is the primary strategy for context management on the Claude API.

The drop-the-oldest idea resembles something chat interfaces such as claude.ai can do, which is manage the window on a rolling "first in, first out" basis. Standard API requests behave differently: previous turns are preserved completely and accumulate, along with every tool result in `messages`. The developer should look to server-side compaction first for the reconciliation agent.